# Briefing: safety rules in the `modernize-transform` command

**Subject.** `modernize-transform` is a command in the Code Modernization plugin from Anthropic's claude-plugins-official repository. Proving that a rewritten module matches the old one can involve running legacy code and recording its responses as a baseline. The command gives Claude rules on where to run that code, how to handle secrets and how to clean up.

**Where baselines may be recorded.** Two places are allowed: legacy code running on the local machine, and a test environment the person named. Claude is told never to call a production or third-party service, register an account, or send or change real data for a baseline unless the person approved that exact target in the plan. The plan must say which calls are made and which of them write.

**Secrets in recordings.** A token, password or session cookie found in a recorded response counts as a secret. It is to be swapped for a fixed fake value before anything is saved, and it is never to be printed.

**Secrets in tests.** The test-engineer subagent, which writes the Step 1 characterization tests (tests that encode observable legacy behavior as inputs and expected outputs) to `modernized/$system/$module/src/test/`, is told that no credential from legacy code becomes a fixture. It uses fake values of the same shape and reads anything live from environment variables.

**Running work.** Every subagent runs in the foreground, and Claude is told to wait for its result and never to end its turn while one is still going. Any server or other process Claude started, such as a legacy app on a local port or a watcher, must be stopped before finishing, and Claude must say it did so.